One catch-all message, "Claude isn't here", is confusing staff at a regional airline, where a self-service page lets crew managers paste a Slack channel's IDs to check its status.

The page calls List Slack Channels in the Claude Tag API (beta, Claude Enterprise organizations only) with `slack_workspace_id` and `slack_channel_id`. With all of its Slack ID parameters supplied, that request, like List Slack Workspaces with `slack_workspace_id`, has three outcomes that deserve separate messages:

- **One item:** the channel or workspace is set up, so Claude Tag holds a settings record for it.
- **An empty list:** it isn't set up under those IDs. A channel shared with a whole Slack Enterprise Grid might be stored under the Grid's ID, so empty doesn't always mean absent.
- **A `404`:** the workspace isn't yours, or it is a Grid workspace that isn't set up.